**`--load-warmup` in MCP Inspector load testing**

`--load-warmup <sec>` adds a warm-up period to an MCP Inspector load test. The Inspector runs for that many seconds first, using the same concurrency (the most calls in flight at once) and the same rate (calls started per second) as the main run. Calls made during the warm-up are left out of every figure. Like the other `--load-*` flags, it requires `--load`.